User profiles for Enterprise Frontier Safeguards (EFS) are created one per customer on Claude Platform. The platform then marks the profile as eligible, a necessary step because appearing on Anthropic's eligibility list doesn't give EFS approval. The platform stores the user profile ID with its own record of the customer. The one-profile rule has an exception: a customer who serves Claude to their own customers gets two user profiles instead.